Dmitri teaches an evening programming course and wants his students to define an autonomous helper for a Claude Code plugin entirely by hand, with no generated draft. He needs an ordered list for the whiteboard.

The agent-development skill in the plugin-dev toolkit calls this manual creation and gives seven steps:

1. Choose the agent identifier (3-50 characters, lowercase, hyphens).
2. Write the description with examples.
3. Select the model, usually `inherit`.
4. Choose a color for visual identification.
5. Define tools, if restricting access.
6. Write the system prompt.
7. Save the file as `agents/agent-name.md`.

The first five steps fill the file's YAML frontmatter, and the sixth fills the Markdown body, which becomes the system prompt. `inherit` means the agent uses the same model as its parent. Step five is conditional because an agent whose `tools` field is omitted has access to all tools.